Sam has Claude Code drafting release notes from 300 merged pull requests in a terminal on his desktop. Before leaving, he quits the terminal app but keeps the computer on. When he opens the Claude app on the train, the session is offline. He was using Remote Control, the feature for steering a local session from a phone or browser, and it depends on the `claude` process as well as a powered-on computer. Closing the terminal or stopping that process ends the connection, so Sam needed to leave both running.